Managed Agents support for mid-conversation system messages, which are system instructions added after a conversation has started, varies by platform. Claude Platform on AWS lists Managed Agents as available alongside the Messages API. Amazon Bedrock (bedrock-runtime), Claude Models on Google Cloud (Google managed), Microsoft Foundry (hosted on Anthropic) and Microsoft Foundry (hosted on Azure) each list the Messages API alone, and on bedrock-runtime that access is through InvokeModel, not Converse. In Managed Agents the instruction is a `system.message` event.